**Own Entra app, Claude Office add-in. Any config keys that can't be directory extensions?**

Six keys are excluded: `entra_sso`, `graph_client_id`, `graph_cloud`, `entra_scope`, `gateway_auth_source` and `allow_1p`. The add-in reads those from the manifest only. With a bring-your-own Entra app (one set through `graph_client_id`), any other config key can be delivered per user. You register a directory extension on your app named exactly as the key and add it as an ID-token optional claim, which the add-in receives as `extn.<key>`.

Length is the other restriction. The 256-character limit on extension attribute values still applies on your own app. A longer value, such as most `access_policies` arrays, goes in the manifest or in a bootstrap endpoint response instead.